**Q: I suspect keeping one Claude Code session open all day costs more than splitting the work up. Am I right, and what should I do instead?**

You are right. Each turn re-reads the turns before it, so turn 40 is also re-reading the previous 39, and one long session costs more than the same work spread over a few short ones. Lydia Hallie's August 14, 2026 article on Claude Code sessions advises `/clear` when you start something new and `/compact`, which replaces the conversation with a shorter summary, when the earlier part of the same task is done. Run `/rename` before `/clear` if you will want the session back later. When compacting, tell `/compact` what to keep, or add a "Compact instructions" section to CLAUDE.md if it is always the same thing.